**Estimating input tokens for Claude Opus 5.6 with the editor tool**

*I'm building a cost spreadsheet for this Python call and can't tell how much the `tools` entry contributes:*

```python
client = anthropic.Anthropic()

response = client.messages.create(
    model="claude-opus-5-6",
    max_tokens=1024,
    tools=[
        {
            "type": "text_editor_20250728",
            "name": "str_replace_based_edit_tool",
        }
    ],
    messages=[
        {"role": "user", "content": "Add docstrings to utils/helpers.py."}
    ],
)
```

Put 974 in that cell. On Claude 4.7 and later models, a group that includes `claude-opus-5-6`, version `text_editor_20250728` of the text editor tool needs 974 additional input tokens beyond the request's base tokens. Claude Mythos Preview has the same 974-token figure. Those tokens fall under the model's standard input pricing. If your spreadsheet also covers Claude 4.6 or earlier models, give them their own row, because the same tool version adds 745 tokens there.